A part-time finance director is preparing a note for the board of a logistics company. She would like to ask an AI assistant for the totals on the income statement, but she needs to know where those totals come from: the books themselves, or the assistant's own arithmetic.

The marketplace listing for the Pennylane connector for Claude answers this directly. According to the listing, figures come straight from Pennylane's ledger and are computed server-side. Server-side means the calculation happens on the server and is finished before the number reaches Claude, so Claude doesn't recalculate amounts itself. When she asks Claude about the trial balance, the income statement or the balance sheet, the amounts are by that account the ones computed from the ledger in Pennylane, the accounting platform where her company's books are kept.